The `id` field in the Claude API's Delete External Key response is deprecated. It contains the ID of the deleted External Key, but it always has the same value as `external_key_id`, which is the field to use instead. Code that handles this beta organization endpoint's response loses no information by switching from `id` to `external_key_id`.